An ID can stand in for a filename inside a session's sandbox. When a developer attaches an uploaded file to a Claude Managed Agents session and gives no destination, the file appears in the uploads directory under its ID, at `/mnt/session/uploads/<file_id>`. Giving the upload a descriptive name helps the agent identify it in that case. A developer who prefers a location such as `/mnt/session/uploads/data.csv` sets the optional `mount_path` field to `/data.csv` on the file's entry in `resources`. Claude Managed Agents is a beta feature.